**Why these physics scores don't line up with published ones**

Placing Anthropic's physics scores for Claude Opus 5.5 next to published benchmark numbers would mislead. The reference solutions are unpublished, and the grader, Claude Opus 4.6, awards partial credit against them. The wording of the problems also differs from the public version, since expert reviewers corrected the statements. The 70 problems in question form an Anthropic-internal set adapted from CritPt, a public frontier physics research benchmark, and its scores aren't comparable with CritPt's published results.